**Whether two Claude API customers can hit the same cached prompt**

Two organizations that send the very same prompt to Claude do not read each other's cache entries. Depending on the platform, two workspaces inside a single organization may be kept apart as well. Within the permitted scope, a request reaches an entry only if its prompt is identical up to the point marked with `cache_control`. That match is enforced by the prompt caching cache key, which is a cryptographic hash of the prompt up to that point.